**Matching a Claude Code prompt event to its transcript entry**

Linking an exported `claude_code.user_prompt` OpenTelemetry event to Claude Code's saved session transcript requires the UUID of the user message the prompt produced. Command dispatches offer no such key, since a command can yield zero or many messages. Prompts taken from the queue during a turn (`delivery.mode` of `mid_turn`) match on `attachment.source_uuid` in `queued_command` attachment entries, though some have no entry. Because the transcript format is internal, a pipeline built on this match can break on any release. The attribute that supplies the UUID is `message.uuid`.